**Fixing one incompatibility on a thread may reveal another**

A request with `thread` can break more than one rule of message threads, the beta server-side conversation feature of the Claude Messages API, yet the error identifies a single cause. Removing that feature therefore may not be enough for the next attempt to pass. The alternative is to leave out `thread` and send the complete conversation. For most requests that use an unsupported feature or come under an unsupported organization setting, the API answers with status 400 and the `error_code` `thread_unsupported_request`.